`EnvironmentWorker`, available in the Python, TypeScript, and Go SDKs, can serve the tools of an MCP (Model Context Protocol) server as custom tools in a Claude Managed Agents self-hosted sandbox (beta, header `managed-agents-2026-04-01`). The worker asks the MCP server for its tool list once, at startup. It cannot add tools to a session that is already running. Wrapped tools are therefore declared up front, as `custom` entries in the agent's `tools`, and are never discovered at runtime.